# Runbook: the Friday tidy-up of a recipe assistant's memory

Our recipe assistant runs on Claude Managed Agents through the Claude API. Its notes live in a memory store (beta), a collection of text documents addressed by path that survives from one session to the next. The store can be managed straight through the API with no session running, which is how we review entries, correct bad ones and load new material ahead of time. In the Python below, `client` is an SDK client and `store` is the store object.

**1. Look at the top level.** Passing `depth=1` limits the result to the immediate children of the prefix.

```python
page = client.beta.memory_stores.memories.list(
    store.id,
    path_prefix="/",
    depth=1,
)
for item in page.data:
    print(item.type, item.path)
```

The order of results is stable and is chosen by the server.

**2. Open one directory in full.** Change the prefix to `/desserts/` and drop `depth`, or set it to `0`, to get everything beneath that directory. No middle setting exists: `depth=2` comes back as a `400` error.

**3. Check the prefix.** The trailing `/` is mandatory. Matching works on complete path segments, so `/desserts/` finds `/desserts/tarts.md` and skips `/desserts-old/tarts.md`. Lookalike directories need a listing of their own.

**4. Expect changes since last week.** Anything a session writes to a mount attached as `read_write` is saved back to the store, recorded as an immutable memory version attributed to that session, and kept in sync with other sessions on the same store. If a session runs in a self-hosted sandbox, its directory is only a local copy that the worker syncs, so its newest edits are absent from this listing until a sync happens.